**A complete labeled color question to copy**

A hobbyist wiring her smart lamp to an assistant has written a Model Context Protocol (MCP) server. The lamp takes hex values, but her family should choose among color names, one at a time. She wants a full, correct field definition to start from.

MCP's elicitation feature lets a server request information from the user through an `elicitation/create` form. A pick-one field with labels is a `TitledSingleSelectEnumSchema`, and in schema version 2026-07-28 it looks like this:

```json
{
  "type": "string",
  "title": "Color Selection",
  "description": "Choose your favorite color",
  "oneOf": [
    { "const": "#FF0000", "title": "Red" },
    { "const": "#00FF00", "title": "Green" },
    { "const": "#0000FF", "title": "Blue" }
  ],
  "default": "#FF0000"
}
```

She places this object under a key in the form's `requestedSchema.properties`. Only `type` and `oneOf` are required. The top-level `title` names the whole field, while the `title` inside each option labels that single choice.